Haruto, a graduate student, sees his Claude Duet invitation arrive while he is at his laptop. He isn't sure which device to use, and he has two Google accounts on his Android phone.

Setup happens on the phone. Open the invitation email there and follow the setup steps for iPhone or Android. Use the Apple or Google account linked to the email address you gave on the waitlist, since access is tied to that address. For Haruto, that settles which Google account to pick. Then open Claude Duet and sign in with your Claude account.

If the app doesn't show up right away, wait a little: it can take a few minutes to become available after you accept the invitation. Claude Duet is a research preview for Pro, Max, and Ultra plans in the US, India, Indonesia, Brazil, and Japan.